**Watching and reading a load test in the MCP Inspector web client**

To follow a load test as it happens in the MCP Inspector web client, read the running call count and the newest p50 and p99 figures in the progress line. A run that need not finish can be cut short with **Stop**. Afterwards, counts, rates and the latency percentiles of both successful and failed calls appear in tables, along with any warm-up, steps, stages and error messages that the run produced. Those tables are the summary, and its fields are those of a command-line run.